**Who can connect Okta to Claude**

Whether someone is able to connect Okta to Claude depends on what they hold on both sides. In Okta they need administrator access. In Claude, the required role varies by organization type: a Team or Enterprise plan calls for an Owner or Primary Owner, while a Console organization calls for an Admin. The organization's domain must also be verified beforehand in the Identity and access settings of Claude. Together these are the requirements for configuring Okta single sign-on (SSO) for Claude.